**Which platforms support Managed Agents permission policies?**

*Is tool-call approval for Claude Managed Agents limited to the direct Claude API, or can I use it through a cloud provider?*

It isn't limited to the Claude API. Permission policies, which control which agent toolset, MCP, and custom tool calls can run, are available on four platforms, in beta on each:

- Claude API
- Amazon Bedrock
- Claude Platform on AWS
- Claude Models on Google Cloud (Anthropic managed)

Some behavior differs on Amazon Bedrock. There, an agent toolset or MCP toolset sent with no permission policy gets `auto`, where the server decides whether to allow, deny, or ask about each call. Where `auto` isn't available, it gets `always_ask`, which holds each call for your approval.